**Q: Subagent's taking forever in Claude Code. Stuck waiting?**

You can keep working. Pressing Ctrl+B sends the running subagent, the separate Claude instance handling your delegated task, to the background. The conversation continues while it runs, and its results surface automatically when it finishes. To see anything that is currently running in the background, use this command:

```
/tasks
```

Anthropic describes both the Ctrl+B shortcut and the `/tasks` command in its April 7, 2026 guide, "How and when to use subagents in Claude Code."